An internal tools administrator is about to let colleagues build their own AI helpers and wonders what happens if everyone takes up the offer. TRY, the Norwegian advertising and marketing group, found out after adopting Claude Enterprise. According to Anthropic's case study, TRY employees created numerous specialized internal AI agents for different creative, strategic and operational functions. The volume brought a problem of finding the right one. Kaare Øystein Trædal, CCO at TRY, said: "So many agents have been created across the company that we need to group them or implement a naming convention so people can orient themselves towards the right ones." His remark names two possible remedies, grouping the agents or adopting a naming convention, as something TRY still needed to do.